**Worked example: taking one improvement through FDE App's plan and scope components**

FDE App is a plugin in the Claude marketplace. Its connector, named "Fde App", connects to fde.digitaloperationsinstitute.com. This example follows a hypothetical operations lead who wants to fix a slow workflow, and it uses only the functions that the plugin's listing assigns to the plan and scope components.

**Planning the change.** The lead turns to plan, the component for deciding what to change. According to the listing, plan ranks the company's pains around the one constraint and drafts a Roadmap. Suppose that the slow workflow is a candidate for improvement and is approved. Plan turns approved candidates into Projects, so this one becomes a Project. Each step is also sorted under one of six labels:

1. remove
2. code
3. decision model
4. LLM (large language model)
5. agent
6. person

Suppose that one step of the workflow is sorted as remove, another as LLM, and a third as person.

**Specifying and rolling it out.** The lead next uses scope, the component that specifies a change and rolls it out. The listing says that it produces Technical Scopes that a builder can follow. It also produces eval plans (plans for evaluation) for anything with AI in it, and the step sorted as LLM meets that condition. Release gates and rollout and training plans are further outputs of scope. The component's coverage extends past launch, because the listing also names checks after go-live.